Panel scripts and lettering guides for an indie comic come from a Claude agent, and the studio's C# tool copies them to a shared drive. The first draft of the tool builds each local path from whatever name the file arrives with.

For Claude Managed Agents session files, that name is outside the developer's control: the agent or the uploader chose `file.Filename`. The local path should use `file.ID`. The loop walks the beta listing with `Paginate()` and passes over any entry whose `Downloadable` is not `true`.

```csharp
var outDir = Directory.CreateDirectory(Path.Combine("session_files", session.ID));
var files = await client.Beta.Files.List(new() { ScopeID = session.ID, Betas = ["managed-agents-2026-04-01"] });
await foreach (var file in files.Paginate())
{
    if (file.Downloadable != true) continue;
    using var download = await client.Files.Download(file.ID);
    await using var target = File.Create(Path.Combine(outDir.FullName, file.ID));
    await (await download.ReadAsStream()).CopyToAsync(target);
    Console.WriteLine($"{file.ID} {file.Filename}");
}
```

The last line prints the ID beside the original name, so the artists can tell which file is which.